# Decision Guide: Zoom GraphQL or the Zoom REST API

Zoom offers a REST API with 600+ endpoints and a GraphQL API, in beta, in which the client names the exact fields it wants from a single endpoint. The recommendations below come from the GraphQL reference in the partner-built Zoom plugin for Claude, found in anthropics/knowledge-work-plugins.

**Weigh the beta's limits first.** The reference lists four:

1. Coverage: some REST endpoints have no GraphQL counterpart.
2. Stability: features may change during the beta.
3. Access: an explicit signup is required, at https://beta.zoom.us/key/GRAPHQL.
4. Documentation: it is less comprehensive than the REST documentation.

**Then match the project to a row.**

| If the project... | The reference recommends |
|---|---|
| picks specific fields out of complex nested data | GraphQL |
| makes several related queries in one request | GraphQL |
| is a mobile app where bandwidth matters | GraphQL |
| works with interconnected user, meeting and webinar data | GraphQL |
| is a prototype, or an exploration of the API | GraphQL |
| needs all 600+ endpoints | REST |
| is a simple CRUD (create, read, update, delete) application | REST |
| requires HTTP caching | REST |
| belongs to a team unfamiliar with GraphQL | REST |
| treats production stability as critical | REST |

Two of the REST rows follow from the beta's limits. The reference favors REST for full endpoint access because GraphQL coverage is incomplete, and it favors REST where production stability is critical because GraphQL is still a beta.